**The Claude Code champion kit comes from Anthropic's Help Center, so I can forward it to my whole org as is, right?**

Check it first. The champion kit is the guide for engineers who help their teams adopt Claude Code, and it is designed to be handed to colleagues. However, Claude Code is updated frequently, and the kit itself asks you to verify version-specific details against the documentation at code.claude.com/docs before distributing the material internally.

In practice, read through whatever you plan to share, such as the quick-reference sheet of techniques, and compare anything that could depend on the Claude Code version with the current documentation. The kit also lists dedicated pages for the Quickstart, Common workflows and Skills under code.claude.com/docs.